The AWS account is what zero data retention (ZDR) applies to on Amazon Bedrock, so a company offering ZDR on Claude to its end customers (its own customers) sets it up for each account that serves them. AWS might have turned on ZDR for some accounts already, and the Anthropic account team is the one to ask which. A company that accepted the version of the terms shown in the Verification Portal doesn't need to accept again.